Promotion, in the claude-tag-oncall plugin for @Claude Tag in Slack, moves knowledge from the oncall memory (the workspace's shared oncall notes, one section per team) into the team's own runbook or policy doc. It is proposed when a recorded fact has been confirmed three times, or when it has grown into a procedure. A person accepts the proposal, and the memory keeps a dated pointer.